A climbing gym exports member check-ins to `data.csv` and wants an agent to find the quiet hours. The developer's draft reads the whole file into a string and glues it onto the user message.

Claude Managed Agents lets a session use the file as a resource, and the first step is uploading it. In the Ruby SDK, the beta method `client.beta.files.upload` takes the local file as a `Pathname`, so the script needs `require "pathname"` beforehand.

```ruby
require "anthropic"
require "pathname"

client = Anthropic::Client.new
file = client.beta.files.upload(file: Pathname("data.csv"))
puts "File ID: #{file.id}"
```

The returned object's `id` is the value to keep. It becomes the `file_id` of a file resource, for example `{type: "file", file_id: file.id, mount_path: "/data.csv"}` in the `resources:` array of `client.beta.sessions.create`.